**Getting a 400 from `sessions.create()` in Claude Managed Agents (Python) after I put outcomes in `initial_events`. What does it reject?**

Check two things. The whole create request fails with a 400 if `initial_events` holds more than one `user.define_outcome`, or if the outcome has no `rubric`. With a single event that includes its rubric, the call creates the session and defines the outcome (the graded goal the agent works toward) in one round trip:

```python
session = client.beta.sessions.create(
    agent=AGENT_ID,
    environment_id=ENVIRONMENT_ID,
    initial_events=[
        {
            "type": "user.define_outcome",
            "description": "Produce a CSV of competitor prices",
            "rubric": {"type": "text", "content": RUBRIC_MD},
        }
    ],
)
```

This is the same event you would otherwise send after creation through the beta sessions API, and the same rules apply to it.